**Q: I need a retry loop in a helper I'm contributing to the Anthropic TypeScript SDK. I was going to retry only on 429 and server errors, with a fixed one-second wait. Would that pass review?**

It wouldn't match the rules. The CLAUDE.md of anthropic-sdk-typescript requires a retry loop in a helper, meaning hand-written public code built on the generated client, to follow the client's rules. The retryable HTTP statuses are 408, 409, 429 and 5xx, so your list is missing 408 and 409. Delays must have jitter, that is, random variation in the wait, which a fixed pause lacks. Delays must also be capped, so the wait between attempts has an upper limit.